A `transparency_log_consistency_proof` object is what the Compliance API returns for a consistency request to the Access Transparency transparency log (beta), and that string is always the value of `type`. Its `hashes` field lists the proof hashes as base64 strings in RFC 9162 order. Its `checkpoint` field is a string with the latest signed checkpoint, which is the one the proof extends to and which carries the tree size (1207 here).

```json
{
  "type": "transparency_log_consistency_proof",
  "hashes": [
    "dGw0aPzu2N0pdc4C5ZAvNIbkXF7J6F9ZQLkPpV6v8Vg=",
    "9PSWm1T9RUmhjF6z6YQzB9CW6E2m2n3mK0aVgqf5Qm0=",
    "..."
  ],
  "checkpoint": "axt.anthropic.com/25f6429a-3293-49bf-afed-cb312911554b\n1207\nC6C4HzGRqDNlbu54LWCvpDX0NcB5DRTmLcjM4u5vWUI=\n\n— axt.anthropic.com/25f6429a-3293-49bf-afed-cb312911554b q83vATBFAiEAvL8m…(base64)…\n"
}
```